**We're getting our Zoom App ready for Marketplace review, and a teammate mentioned response headers. Which ones does the Zoom plugin's starter app send, and are they optional?**

The Hello World Zoom App quick start, in the partner-built Zoom plugin for Claude (anthropics/knowledge-work-plugins), says that OWASP security headers are required for Zoom Marketplace approval. Its Express middleware sets four of them:

```javascript
// OWASP security headers (required for Marketplace approval)
app.use((req, res, next) => {
  res.setHeader('Strict-Transport-Security', 'max-age=31536000');
  res.setHeader('X-Content-Type-Options', 'nosniff');
  res.setHeader('Content-Security-Policy', "frame-ancestors 'self' zoom.us *.zoom.us");
  res.setHeader('Referrer-Policy', 'same-origin');
  next();
});
```

The headers are Strict-Transport-Security with `max-age=31536000`, X-Content-Type-Options with `nosniff`, Content-Security-Policy with `frame-ancestors 'self' zoom.us *.zoom.us`, and Referrer-Policy with `same-origin`. The `frame-ancestors` value allows the app's own origin, `zoom.us` and its subdomains.